macOS Retina displays capture screenshots at a device pixel ratio of 2, which makes the image twice the resolution of the logical screen coordinates. With the Claude API computer use tool, Claude's coordinates refer to the pixels of the screenshot it received. An integration running on such a display has two fixes to choose from: downscale the screenshot by 2x before sending it, or halve the coordinates that Claude returns before issuing the click.